**Where do I see my MCP server in Claude Desktop?**

*Added a Model Context Protocol (MCP) server to Claude Desktop. How do I check its status? I can't find a servers page anywhere.*

Start from the chat input box in Claude Desktop. Click the plus icon there, then look for your MCP server under **Connectors** or **Plugins**. Check both headings, since your server may be listed under either one.

If the server doesn't connect, work through the usual MCP connection checks: read the client's logs, confirm that the server process is running, and test the server on its own with the MCP Inspector, the interactive testing UI for MCP servers.